**Q: One of the sites in my daily research roundup throws up a CAPTCHA now and then. Will Claude just get past it on a scheduled run?**

Don't count on it. When a site shows a CAPTCHA during a Claude scheduled task, the task may wait for your answer, or it may finish without that site. For your roundup, that means a run could be held up until you respond, or the result could arrive with nothing from that site in it. Each scheduled task runs as its own session, so you can review the results of a run to see how it went.